Amazon Bedrock's `bedrock-runtime` SDK may be installed at an earlier version if you used the commands from the instructions for installing an SDK for accessing Bedrock. That version leaves a request unattributed to its end customer unless you add `user_profile_id` to the request body yourself, at the top level:

```json
"user_profile_id": "uprof_011CZkZCu8hGbp5mYRQgUmz9"
```

The latest `AnthropicBedrock` client takes the ID for you, but check which models need an earlier SDK version before upgrading.